The onboarding checklist at a dental-supply distributor has two steps for a new set of Claude plugins: test the repository, then look at what arrived after connecting it. A developer proposes dropping the second step whenever the first comes back spotless.

That second step should stay. Marketplace validation in the Plugins API, available to Claude Enterprise organizations, previews a synchronization through `validate_repository` (a public GitHub repository) or `validate_archive` (an uploaded `.zip`). Its coverage is limited to the checks on content that a synchronization starts with, and the content scan is never run. A plugin with nothing against it in the report can therefore still fail or be skipped when the marketplace synchronizes. Files that the scan is unable to check are one example: validation raises no error for them. A result of `valid: true` says only that `marketplace.json` is well-formed and that `plugin_errors` is empty.